Before a scheduled client review, an advisor can ask to be prepared for it; after a client meeting, the advisor can ask for a recap email and notes for the CRM (customer relationship management system) covering that day's conversation. Sample clients stand in for real ones in the two example prompts: the Nguyen family for a 2pm review, and Sarah Chen for the recap. These requests illustrate Pre-Meeting Prep and Post-Meeting Follow-Up, the meeting uses named in the Claude marketplace listing for the Financial Advisors plugin.